A support team supervisor at an internet provider had piles of call records and no quick way to see what each call covered or what should happen next. She looked for how another telecom company used a customized AI model on such material. SK Telecom, a major South Korean operator, described its use in Anthropic's July 10, 2024 announcement on fine-tuning Claude 3 Haiku in Amazon Bedrock. Fine-tuning trains a custom version of a model for a tailored workflow. According to Eric Davis, Vice President, AI Tech Collaboration Group, SK Telecom's fine-tuned Claude model "efficiently generates topics, action items, and summaries from customer call logs." He added that it breaks down complex customer issues into manageable steps for better problem-solving. Davis said embedding the model in customer support had measurably improved internal processes and overall customer satisfaction.